**Shared proxy ranges and the Claude IP allowlist**

Adding a shared proxy egress range to a Claude IP allowlist lets in the proxy vendor's other customers as well as the organization's own people. This matters for organizations that run Claude Desktop with IP allowlisting turned on and must get one particular host through their proxy: `bridge.claudeusercontent.com`. The preferred setup sends it out by the egress already used for `api.anthropic.com` and `claude.ai`. Allowlisting a separate egress address for it is the second choice, and only if no one but the organization uses that address.